**Q: Before I install it, what can the Zoom Plugin in knowledge-work-plugins actually help me with? I mostly need planning and troubleshooting.**

Both are among its primary capabilities. The Zoom Plugin, found in partner-built/zoom-plugin of the anthropics/knowledge-work-plugins repository, helps choose the right Zoom surface for a use case, so you can begin from what you want to accomplish. It plans Zoom integrations across five areas: REST APIs, SDKs, webhooks, OAuth and MCP. For troubleshooting, it debugs broken Zoom integrations. It also supplies deep product-specific reference material, which is kept under the `skills/` directory. A further capability on its list is building focused Zoom implementations, which matters once the planning is finished.